Claude's OpenTelemetry traces, generated by the Claude API and the Anthropic SDK, are useful beyond debugging. A team can build evals from them, drawing on real traffic. Each Claude request can also be shown inside the application's own traces, where it is linked to the user or the feature that sent it.